Customer-managed encryption keys (CMEK) for Claude can use a Google Cloud KMS key that already exists, so creating a new key is optional. Two preparations happen in Google Cloud, in order. First, add the organization label `anthropic-org-<ORGANIZATION_UUID>` with the value `true`, using your lowercase Anthropic organization ID. Second, grant Anthropic's service account, `anthropic-cmek-client-us@gcp-anthropic-cmek-clients.iam.gserviceaccount.com`, access to the key.